Creating "instant trust in financial services" is one half of a mission statement quoted in an Anthropic customer case study; the other half is unlocking "superhuman abilities for risk teams with AI." The company with this mission builds Claude-powered agents that automate fraud detection, document verification, and risk analysis. It is Inscribe, and the words come from its co-founder and CTO, Conor Burke.